Which retirement date applies to a deployment depends on who operates the platform. Partners run Claude Models on Google Cloud (Google managed) and Amazon Bedrock, and they choose their own dates. On Claude Platform on AWS, Claude Models on Google Cloud (Anthropic managed), and the Claude API, all operated by Anthropic, one shared date of January 22, 2027 ends service for Claude Opus 4.5, whose ID is `claude-opus-4-5-20251101`.